**What does scanning a big skill cost?**

*Q: One of our power users edits a roughly 1 MB skill many times a day. We run Claude Desktop on third-party (3P) with skill scanning on. Is it scanned once, or should I expect that on our bill?*

Expect it on the bill. Every save starts a new scan, and a single scan of a 1 MB skill or plugin can consume several hundred thousand input tokens. Ten saves mean ten scans. The scans run on your organization's own inference provider, which your organization pays, and the tokens count toward the user's token limit.

Longer plugins can add requests too: Claude Desktop 20.12914.0 or later scans a longer plugin in parts, sending at least one request for each part.